If you open an MCP tunnel's page in claude.ai and find no **Connect tokens** section, you are looking at a research preview tunnel. The same is true when the page carries **Beta token** or a **Beta** badge; any one of those signs is enough. Before tracking expiry dates or checking certificate renewal for it in Claude Enterprise, begin with "Upgrading from research preview", unless a credential leak needs a response first.